**Gateway model discovery in Claude Code 2.1.257**

Gateway model discovery, turned on with the variable below, received two changes in Claude Code 2.1.257. It now runs even when `CLAUDE_CODE_DISABLE_NONESSENTIAL_TRAFFIC` is set, since it only queries the user's gateway. Discovered entries in the `/model` picker can also carry a `description` supplied by the gateway, while entries without one still read "From gateway".

```bash
CLAUDE_CODE_ENABLE_GATEWAY_MODEL_DISCOVERY=1
```